**I recall a 2-minute wait before stopping sandboxes on Docker Compose. We changed `CMA_SANDBOX_MAX_IDLE`, though. Is 2 minutes still right for our self-hosted Claude Managed Agents upgrade?**

Two minutes is the wait for the default setting only. The rule is to wait 1 minute longer than `CMA_SANDBOX_MAX_IDLE` in the old release's `.env`. If you set it to 5 minutes, for example, wait 6.

The pause lets idle sandboxes save their memory store files. Start it after no session is running and, if you run workers outside the stack, after no work item is `stopping`. Once the time has passed, go to the old Compose directory and run:

```bash
docker compose stop sandbox
```

Add `cma-egress` to that command if you use the egress gateway.